**Q: I assumed that Claude can only read tasks through the xTiles plugin. Do I still have to add or remove them by hand?**

That assumption is mistaken, because the xTiles plugin's listing in the Claude marketplace includes tools for changing tasks as well as reading them. It names five task tools. For reading, there are `xtiles_get_task` and `xtiles_list_tasks`. For making changes, there are `xtiles_create_tasks`, `xtiles_update_task` and `xtiles_delete_tasks`. Note the exact spelling: the create, list and delete tools use the plural "tasks," while the get and update tools use the singular "task." Among the plugin's 24 listed tools, tasks are the only object with update and delete tools.